**Q: I'm referencing my custom Agent Skill's files at `/skills/skill_01AbCdEfGhIjKlMnOpQrStUv/` in Claude's code execution container. Isn't the folder named after the ID?**

That path is wrong: the folder takes the Skill's name. When a Messages API request lists Agent Skills in its `container` parameter, their files are copied into the code execution container at `/skills/{skill-name}/`.

For an Anthropic pre-built Skill, the name is a short one such as `pptx`, which gives `/skills/pptx/`. For a custom Skill, it is the `name` value in the YAML frontmatter of `SKILL.md`, so a Skill with `name: dcf-analysis` lands in `/skills/dcf-analysis/`. The `skill_01...` identifier belongs in the request's `skill_id` field, and it doesn't appear as the directory.